Ask Claude, the internal knowledge assistant that Anthropic developed, substantially reduces ticket volume for the company's lean people operations team, Anthropic says. It credits this with preventing burnout and letting HR professionals spend time on higher-value work like strategic planning and employee development. The system particularly benefits technical teams, who can debug issues and find technical documentation without waiting on IT support queues.